"I have the meeting service object, so where do the camera controls live?" asks a contractor who has inherited a C++ meeting app from another team. He has searched that object for camera methods and is unsure which call to make first.

The Zoom plugin's Windows Meeting SDK guide describes a two-step path. From `IMeetingService`, he calls `GetMeetingVideoController()`, which returns the `IMeetingVideoController`. That controller then hands out three advanced video helpers:

- `GetMeetingCameraHelper(userid)` returns `IMeetingCameraHelper`, for remote pan, tilt and zoom control.
- `GetSetVideoOrderHelper()` returns `ISetVideoOrderHelper`, for gallery video order (Windows-only).
- `GetMyCameraController()` returns `ICameraController`, for the local camera device (Windows-only).

The guide's code checks the controller for null before asking it for a helper:

```cpp
IMeetingVideoController* videoCtrl = meetingService->GetMeetingVideoController();
if (!videoCtrl) return;

unsigned int targetUserId = 12345;
IMeetingCameraHelper* cameraHelper = videoCtrl->GetMeetingCameraHelper(targetUserId);
```